Ben's team logs the `request-id` header from each Claude API response. During an incident at their insurance quoting service, he wants to jump from a log line to the matching trace and then see which endpoints are failing.

OpenTelemetry spans for Claude API requests carry these attributes:

- `anthropic.request.id` is the value of the `request-id` response header.
- `http.request.method` is the HTTP method, for example `POST`.
- `http.route` is the endpoint's path with placeholders for path parameters, for example `/v1/sessions/{session_id}`.
- `http.response.status_code` is an int holding the final response's HTTP status code.

Ben searches `anthropic.request.id` for the logged value, then groups spans by `http.route` so that calls to different sessions count as one endpoint. For a stream, the status code is the one sent with the headers. When there was no response, `http.response.status_code` is absent, so a filter on it misses those requests.